**Reference card: the identifiers you copy during CMEK setup on Claude Platform on AWS**

Setting up customer-managed encryption keys (CMEK), where your own AWS KMS key encrypts a workspace's data, involves several identifiers, and each belongs in a different field.

**Key ARN.** This value identifies the KMS key to Claude. Open the key under **Customer managed keys** in the AWS KMS console to copy it, or read `KeyMetadata.Arn` from the output of `aws kms create-key`. The person who adds the key in the Claude Console needs it.

**Alias.** An alias such as `anthropic-cmek` is a label for the key in AWS. It can't stand in for the key ARN, because Anthropic rejects alias ARNs. Multi-Region keys are rejected too.

**Display name.** You type this in the Claude Console after signing in through AWS. On the Data retention page, find **Encryption keys** (choose **Organization** in the dropdown at the top if it's missing), click **Add key**, and enter the name. Then select the key in **KMS key ARN**, or click **Enter ARN manually** and paste the ARN if the key isn't offered, and click **Add**.

**Compartment ID.** A workspace receives this when it is created. It goes in the key policy's `StringEquals` entry, under `kms:EncryptionContext:anthropic:compartment_uuid`.

**Workspace ARN.** This is also assigned at creation, and it goes in each `aws:SourceArn` array when the policy lists workspaces that way:

```text
arn:aws:aws-external-anthropic:<REGION>:<AWS_ACCOUNT_ID>:workspace/<WORKSPACE_ID>
```

`<WORKSPACE_ID>` begins with `wrkspc_` and differs from the compartment ID.

The last two identifiers dictate an order when a policy names its workspaces. Create the additional workspace with no key, add its identifiers to every list that the policy has, and attach the key last. Attaching is permanent.